The laundromat app showed the wrong minutes remaining on dryers. The fix was one line, yet the agent's diff also renamed variables and added a class for machine types the company doesn't own. The agent runs Claude Fable 5 at higher effort, the setting that trades latency and cost for intelligence.

Unrequested tidying or refactoring at higher effort can be prevented in the prompt:

```text
Don't add features, refactor, or introduce abstractions beyond what the task requires. A bug fix doesn't need surrounding cleanup and a one-shot operation usually doesn't need a helper. Don't design for hypothetical future requirements: do the simplest thing that works well. Avoid premature abstraction and half-finished implementations.
```

The renamed variables count as surrounding cleanup, and the extra class designs for a hypothetical future. With this prompt the team can keep Claude Fable 5 at higher effort, which often gives the most rigorous output.